Instructions for the model and a sentence saying what the agent is are two different pieces of text, and a Claude Managed Agents agent gives each its own field. A line such as "Always run the linter before finishing" is system prompt material and goes in `system`. A line such as "Cleans up style issues in a repository" describes the agent and goes in `description`. Either string may be omitted, and both are top-level fields with no `agent:{}` wrapper.